A dashboard that displays the work of a Claude Managed Agents environment on Claude Platform on AWS can draw on three calls. It can fetch `GET /v1/environments/{id}/work`, look up one item by ID at `GET /v1/environments/{id}/work/{work_id}`, and read statistics from `GET /v1/environments/{id}/work/stats`. None of them requires a work-specific IAM action, because viewing work is granted by `GetEnvironment`, the same action that reads the environment itself.